`ANTHROPIC_ENVIRONMENT_KEY` and `ANTHROPIC_ENVIRONMENT_ID` are the environment variables read by the Python code below, which starts `EnvironmentWorker`, the SDK worker for Claude Managed Agents (beta) self-hosted sandboxes. The first holds the environment key, which authorizes posting custom tool results. It is passed twice: as the client's `auth_token` and as the worker's `environment_key`. Here `get_order_status` is your custom tool.

```python
environment_key = os.environ["ANTHROPIC_ENVIRONMENT_KEY"]
environment_id = os.environ["ANTHROPIC_ENVIRONMENT_ID"]
async with AsyncAnthropic(auth_token=environment_key) as client:
    await EnvironmentWorker(
        client,
        environment_id=environment_id,
        environment_key=environment_key,
        workdir="/workspace",
        tools=lambda env: [*beta_agent_toolset_20260401(env), get_order_status],
    ).run()
```